A Claude Tag session that is already running holds on to the Bundle instructions it began with, even if those instructions are edited partway through. The revised text applies to sessions that begin once the edit has been made. This timing governs changes to a Bundle's `instructions` field made through Update Bundle in Anthropic's beta organization API:

```
POST /v1/organizations/claude_tag/bundles/{bundle_id}
```